Raising effort on an integration that turns thinking off can make previously working Claude Opus 5 requests fail with a 400 error. This happens when the new level is `xhigh` or `max`, because Claude Opus 5 permits thinking to be disabled only at effort `high` or below. There are two ways out: bring effort back to `high` or lower, or let thinking run, which is the model's default state. The Claude API setting that conflicts with `xhigh` and `max` is `thinking: {"type": "disabled"}`.